Picking the right key is the central task when an app checks a Sign in with Claude (beta) ID token signature by hand. The candidate keys come from the discovery document's `jwks_uri`. After confirming that the token's algorithm is the one the app is set to use, the app chooses a key and passes it to a cryptography library for its language to verify the signature. The chosen key must match the token header on two values: the algorithm, `alg`, and the key name, `kid`.